**Isn't `content` always a string in Claude API messages?**

*Every request I've written to the Claude API sets `content` to a plain string. I assumed that was the only shape, so where would a picture even go?*

A string is one of two allowed shapes. A message's `content` is either a single string, which the API reads as text, or a list of content blocks. A content block is an object whose `type` field says what it contains. To add an image or a PDF, make `content` a list of two blocks, one for the file and one for the text. In Python, with the image supplied by URL:

```python
content = [
    {
        "type": "image",
        "source": {
            "type": "url",
            "url": "https://platform.claude.com/docs/images/vision-example.jpg",
        },
    },
    {"type": "text", "text": "How many birds are in this picture?"},
]
```

The image block comes first because Claude tends to answer better in that order.